The prompt cache is the store where Claude keeps the processed result of content marked for caching, so that later requests with identical content can read it instead of processing it again. According to the Claude Academy course "Claude with Google Cloud's Vertex AI", this cache lives for 5 minutes. An initial request writes to it, and follow-up requests can read from it while it is alive.